High on a ridge, an amateur astronomy club's observatory sends image sets over a weak connection so that an agent can write up the night's log. Some transfers get cut off after a quiet stretch. The club's volunteer developer finds that the proxy in front of its self-hosted Claude Managed Agents server closes any connection that has been silent for five minutes.

Five minutes is too short. A proxy that handles `POST /v1/files`, the upload request of the Files API, needs an idle timeout longer than 10 minutes. A value of exactly 10 minutes doesn't meet that requirement.

The idle timeout is separate from the overall request limit, which must allow 50 minutes. The proxy must also accept 500 MB bodies and have buffering turned off. On self-hosted servers the Files API is in preview, and an upload without the `self-hosted-files-2026-12-09` beta gets a `400` error.